**Q: If `query()` finishes without raising `ResultError`, I can treat the review as good and save the session, right?**

The Claude Cookbook's scheduled repository reviewer recipe does not assume that. After a Python Claude Agent SDK run returns normally, it still treats the run as incomplete in three cases: `subtype` is not `"success"`, `session_id` is `None`, or the structured payload is empty.

```python
if first.subtype != "success" or first.session_id is None or not first.payload:
    print(f"REVIEW-CYCLE-INCOMPLETE stage=run-1 subtype={first.subtype}")
    raise RuntimeError("run 1 did not complete; there is no session to resume")
```

Here `first` is the recipe's `RunOutcome` record, filled from the final `ResultMessage`. For the first run, any of the three conditions prints `REVIEW-CYCLE-INCOMPLETE` and raises `RuntimeError`, because the next cycle would have no session to resume.